# Four mistaken assumptions about hillclimb reports

Hillclimb eval reporting, in the Claude API skill's eval tooling, uses an adapter to convert a run directory into `state.json` (schema v2) and a renderer to turn that file into `report.html`. Each assumption below leads to wasted work or a misread report.

**"I must rename my id column before the adapter can read it."** The built-in adapter recognizes a case id in `results.jsonl` under `prompt_id`, `id` or `case_id`. A file that uses one of those three spellings needs no renaming.

**"A report needs provenance, a rubric and a summary before it renders."** Only three arrays are required. `metrics` lists what each example is graded on, `variants` lists the variants with the baseline first, and `examples` holds every row in the eval set. `source`, `perf_fields`, `metrics_md` and `summary` can all be left out.

**"The tool output in the report is the complete output."** That holds only up to a size limit. When a tool payload exceeds 24 KB, the copy embedded in `report.html` is clipped and carries a pointer to the trace file. Someone investigating the tail of a long search result should open the trace file.

**"The narrative is a log, so earlier rounds' text stays in it."** `summary.narrative` is a model-authored executive summary in markdown that gets rewritten after each round, and it is finalized as a 4-part summary. Wording quoted from a mid-run report may be gone from the final one.